**Q: I've written my audio and video callback classes for a Zoom bot on Linux. What actually switches the raw data on?**

Two steps, as shown in the Raw Recording guide of the Zoom plugin, a partner-built plugin in Anthropic's knowledge-work-plugins repository. First, call `GetMeetingRecordingController()` on the meeting service and then `StartRawRecording()` on the controller it returns. Second, subscribe your callback classes, known as delegates. Audio goes through `GetAudioRawdataHelper()`. Video goes through `GetRawdataRendererHelper()`, and that call takes a `userId`, so it subscribes to one given user's video. Here `AudioRawDataDelegate` and `VideoRawDataDelegate` are your subclasses of `IZoomSDKAudioRawDataDelegate` and `IZoomSDKRendererDelegate`:

```cpp
auto recCtl = m_meetingService->GetMeetingRecordingController();
recCtl->StartRawRecording();

GetAudioRawdataHelper()->subscribe(new AudioRawDataDelegate());
GetRawdataRendererHelper()->subscribe(userId, RAW_DATA_TYPE_VIDEO, new VideoRawDataDelegate());
```